**Ctrl+Enter is supposed to send my queued messages right away in Claude Code, but it acts like plain Enter. What's wrong?**

Your terminal may not report extended keys. In such terminals, `Ctrl+Enter` reaches Claude Code as an ordinary `Enter`. Switch to `Ctrl+X Ctrl+S`, which does the same job and works in any terminal.

Either shortcut immediately sends the messages you have queued, and your current draft goes with them. Two other conditions are worth checking. The feature requires Claude Code v2.1.275 or later. Also, in shell mode, the mode for `!` shell commands, the key only queues your command and does not send it right away.